**Here's my situation: users often open by asking for a recap of some Zoom call, and now and then they go on to change the meeting itself. How does the Zoom plugin for Claude want MCP and REST combined?**

The plugin's `zoom-mcp` skill, in Anthropic's knowledge-work-plugins repository, calls this the hybrid pattern. When the user starts with meeting content or recap intent, Claude uses Zoom MCP (Model Context Protocol) first. A handoff to the Zoom REST API happens only if the next action becomes a deterministic resource-management step, such as rescheduling or deleting the meeting. The handoff is conditional: a user who only wants the recap or the meeting's content never triggers it, and the work stays in MCP.